**Skill, agent, command, hook: a trigger table**

These four component types of a Claude Enterprise plugin (a package that extends Claude for an organization's members) start in different ways.

| Component | What it is | How it starts |
| --- | --- | --- |
| Skill | Instructions and files | Claude loads it when a task calls for it |
| Agent | Helper assistant with its own instructions | Claude can hand it part of a task |
| Command | Saved prompt | A member types `/` and its name |
| Hook | Action | Runs automatically on a session event, such as before Claude uses a tool |